**When Claude Tag can't confirm one organization behind a shared channel**

In a channel shared across several Slack workspaces in an Enterprise Grid, it matters to Claude Tag whether those workspaces belong to one Claude organization. If Claude is unable to confirm that they do, it declines, just as it would for workspaces known to be paired to different organizations. The reply is the same in both cases and describes the channel as "shared among several Claude workspaces". A workspace that isn't paired to any Claude organization is handled as a separate case.